A brand-naming tool offers customers a slider from "safe" to "wild" and passes its value to Claude as a randomness setting. Once the tool switches to Claude Opus 5, requests come back as 400 errors.

The slider feeds `temperature`, one of three sampling parameters alongside `top_p` and `top_k`. Claude Opus 5.6, Claude Sonnet 5.6, Claude Opus 5.5, Claude Opus 5, Fable 5/5.1/5.2, Opus 4.8 and Opus 4.7 all return a 400 when a Claude API request includes any of them. The developer removes these parameters from the request.

The tool's budget tier has a similar problem. Its code was written for Haiku 4.5, and Claude Haiku 5.5 returns a 400 for non-default sampling parameters. The remedy there is the same: delete `temperature`, `top_p` and `top_k`.